A trading symbol such as AAPL, used in the sample instruction "Buy 100 shares of AAPL at a limit of $200", serves as an illustration and is not intended to portray a recommendation. That caveat covers any symbols displayed or discussed. It appears, followed by the words "Member SIPC," in the Interactive Brokers (IBKR) listing in the Claude marketplace.